**Debugging a deployed policy that Claude Code never mentions**

You deployed managed settings, yet the status output on a developer's machine (Claude Code v2.1.242 or later) shows no trace of them on any line. What to check next depends on the delivery method. A `managed-settings.json` file or an MDM policy needs two things verified: that it is in the right place for the OS, and that a policy key is present in it. With server-managed settings, the thing to look at is how the fetch turned out, which v2.1.248 or later reports when you open a shell on that machine and run `claude doctor`.